Priya runs IT for an engineering firm that uses Claude Desktop with a third-party inference provider, a setup the admin settings call Desktop 3P. Every quarter, finance asks her who actually uses the app and roughly what it costs, and she has been emailing team leads for guesses. She also wants a trail showing when other administrators altered the configuration.

The Enterprise Admin Console covers both needs for these deployments. Its usage analytics show each user's Claude Desktop sessions, tokens, and estimated cost, so Priya can report per-person figures in place of guesses. Separately, the console lets her keep an audit record of administrator changes. Usage analytics is off by default, so an Owner or Primary Owner has to turn it on before any numbers appear, and organizations that are HIPAA-ready or have customer-managed encryption keys can't enable it.